**Q: What limits does Sentry Autofix put on the agent, and where do I set it up?**

Setup for Managed Agents: Sentry Autofix runs in Claude Code with Sentry's Agent Plugin. This quickstart, part of Anthropic's claude-quickstarts repository, fixes production errors by pull request with Claude Managed Agents and the Sentry MCP server, and it constrains the agent in three ways. Credentials stay in a vault outside the sandbox. The sandbox itself has no route to the open internet. Each session, which a webhook drives for one Sentry issue, has a hard spend cap.